**Is there a sample agent for spreadsheets in the Claude Agent SDK demos?**

*I'm new to the Claude Agent SDK and I'd like to see an agent that handles Excel work before I build my own. Does Anthropic's demo repo have anything like that?*

Yes. Look in the anthropics/claude-agent-sdk-demos repository under `excel-demo/agent`. That folder holds an agent specialized for Excel, and it gets its spreadsheet abilities from the xlsx skill, a set of skill files stored in the folder at `.claude/skills/xlsx/`. With that skill the agent works with spreadsheets: it can create new ones with formulas and formatting, read and analyze their data, and modify existing ones while keeping their formulas intact.